Having required sign-in for Claude in her consultancy's Slack, Petra drafts an announcement saying that Claude now tracks where people write from and is invisible to anyone without an account. Both claims need correcting.

The Claude Tag toggle that requires sign-in (**Restrict to roles with Claude Tag access** on Enterprise, **Restrict to your organization** on Team) has limits. Claude doesn't check where someone with a connected account sends a message from, so a signed-in consultant's location goes unexamined. People who haven't signed in can still read Claude's replies in the channels they belong to. Claude can also read their posts as context when it responds. Petra's announcement should say that the toggle governs who can send Claude a request, and that reading in shared channels continues in both directions.